The rate of $3 per million input tokens and $15 per million output tokens in Anthropic's Claude model pricing belongs to three Sonnet models: Claude Sonnet 4, Claude Sonnet 4.5 and Claude Sonnet 4.6. Reading a prompt prefix from the prompt cache on them is listed at $0.30 per million tokens. Writing a prefix is $3.75 per million for the 5-minute cache and $6 per million for the 1-hour cache. Of the three, Sonnet 4 and Sonnet 4.5 are retired apart from certain cloud platforms.